**Where structure-based and sentence-based chunking fit**

Structure-based chunking, which splits on elements such as headers or paragraphs, gives the cleanest results when documents have a consistent structure. Sentence-based chunking, which groups several sentences into each chunk, often works well when the collection contains mixed document types. Both are options for dividing documents in a RAG (Retrieval Augmented Generation) pipeline built with Claude on Google Cloud's Vertex AI, and the choice depends on the specific use case.